Lack of subject matter expertise was the top barrier to discernment, which concerns the accuracy and relevance of AI output, in Anthropic's Education Report "How people check Claude's work." Of 129 Claude Academy participants, 62 named a barrier, and missing expertise led their list rather than time pressure, which Anthropic had expected to come first. An answer is hard to judge without knowing what good looks like. Some non-technical participants, for instance, were led by Claude through software-development solutions and couldn't distinguish good code or architecture decisions from bad ones.